# Reading and Removing Code Artifacts in the Claude Compliance API: A Comparison

Among the Apps endpoints of the Claude Compliance API, three act on a single Code Artifact identified by its `artifact_id`. Two of them read content and one destroys it.

| Endpoint | Method and path | Effect |
|---|---|---|
| Download Code Artifact Content | `GET /v1/compliance/apps/code/artifacts/{artifact_id}/content` | Streams the Artifact's current content |
| Download Code Artifact Version Content | `GET /v1/compliance/apps/code/artifacts/{artifact_id}/versions/{version_id}` | Streams the content of one version |
| Delete Code Artifact | `DELETE /v1/compliance/apps/code/artifacts/{artifact_id}` | Permanently deletes the Artifact and all its versions |

## The two downloads

Both download endpoints deliver content the same way. The content is the response body itself, and it is streamed in chunks with no `Content-Length`. They differ in what they select. The `/content` path needs only the `artifact_id` and returns what the Artifact currently holds, while the `/versions/{version_id}` path also takes a version identifier and returns that one version.

## The deletion

Delete Code Artifact has the widest reach of the three. Each download concerns one state of an Artifact, but the `DELETE` call covers the Code Artifact together with every version of it. The operation is destructive and cannot be undone.

Its success response also has a narrower meaning than "the content is gone." When the `DELETE` call returns 200, the deletion has been initiated and the Artifact has been claimed. Removal of the content completes asynchronously, meaning that it finishes separately from the request that started it.